**Q: I've picked an IdP group for each role in our Claude organization's provisioning settings. Anything to check before I save?**

Yes, two things. First, confirm that every Identity Provider (IdP) group you need is mapped to the right role and seat type. Second, make sure that every person who needs access already belongs to the appropriate groups in the IdP before you save the group mappings. Those people should already be assigned to your Anthropic application in the IdP from the time you enabled single sign-on (SSO). When both checks pass, click "Save changes." This applies to group mappings with either just-in-time (JIT) or SCIM provisioning, in Claude and Claude Console organizations alike.